A marathon-coaching app keeps one conversation per runner across a whole training season. The thread is mostly plain talk about mileage, soreness and race plans, and it is getting long. The developer asks which Claude Platform feature to try first.

The first choice is server-side compaction, which is the primary strategy for managing context in long-running conversations for most use cases.

Context editing is the more specialized option. It selectively clears specific content from the history, and it serves scenarios where the developer needs finer control over what is removed. If the coach later pulled large watch-data exports through a tool and only those stale exports had to go, context editing's tool result clearing strategy, `clear_tool_uses_20250919`, would fit. Context editing is in beta and requires the `context-management-2025-06-27` beta header on API requests.